Latency tolerance is an item in a Claude API cost profile that describes how long the work can wait. It asks whether a user is waiting on every response or whether some of the work can be batched. The answer matters because batch processing lowers cost without lowering output quality, but it adds latency.